**Q: Our MCP Working Group just settled a question and I volunteered to write it up. Is stating the outcome enough?**

The outcome alone falls short. SEP-994, the Model Context Protocol (MCP) communication proposal created on 2025-07-17, says decision documentation includes five elements:

- the decision makers
- the background context and motivation
- the options that were considered
- the rationale for the chosen approach
- the implementation steps

Your write-up should therefore say who decided, what prompted the question, which alternatives were on the table, why the winning one was picked, and how it will be carried out. MCP decisions are documented publicly, with technical and governance decisions going in GitHub Issues and SEPs.